A data curator merges files from several experiments and finds NaN entries, the "not a number" marker, in the result. He needs to decide what to do before passing it to a colleague who uses scvi-tools. The data preparation reference in the scvi-tools skill of Anthropic's Bio-Research plugin lists "NaN in data" among its common issues. The cause it gives is missing values, and the solution it gives is to filter or impute. Filtering means removing the entries that have missing values, and imputing means filling them in. The choice between the two is his. Either way, the reference also requires that the AnnData object hold raw integer counts in `adata.X` or `adata.layers["counts"]`.